A Console Admin API key isn't always the right credential for managing workspaces programmatically. When your organization reaches Claude through certain cloud offerings, workspace calls to the Admin API use the base URL and the credentials belonging to that cloud platform instead. The two offerings where this applies are Claude Models on Google Cloud (Anthropic managed) and Claude Platform on AWS.